Every declined request in a security-training platform lands in one log bucket labeled "blocked." The product manager wants to know why requests are being turned down and whether all of them deserve the same treatment, but the bucket says nothing about reasons.

The Claude API supplies this distinction through the refusal category, a value on a refusal that indicates what kind of refusal it is. For each category value, Anthropic documents three things: what the value covers, which models return it, and how to handle it. The platform's developers can record the category with each logged refusal and choose their handling per value. Because which models return a value is part of its definition, they should look up the values for the specific Claude model they call, and look again whenever they change models.